**`tool_choice` spellings by SDK**

`tool_choice` is the Claude Messages API parameter that determines whether Claude calls a tool and, when a tool is named, which one. Four SDK languages spell it differently. Java and PHP use `toolChoice`, with a lowercase first letter. C# and Go use `ToolChoice`, with an uppercase first letter. The Python SDK keeps the underscore form, shown here as an argument for a model that accepts forced tool use, such as Claude Opus 5:

```python
tool_choice={"type": "tool", "name": "get_weather"}
```